**Egress allowlists and the endpoint host for Google Cloud's Agent Platform**

If a network permits outbound traffic only to allowlisted hostnames, the host that Claude Desktop on 3P contacts for inference on Google Cloud's Agent Platform matters. That host is not the same for every location. Choosing `global`, or one of the two multi-regions `us` and `eu`, sends inference to a different endpoint host than a single region like `us-east5` does. The choice is made in the **GCP region** field, whose configuration key is `inferenceVertexRegion`.